Rosa runs IT finance at a logistics firm on a Claude Enterprise plan. A nightly job left by her predecessor pulls the organization's Claude spending in dollars. It began failing, and she wants to reproduce the call by hand before touching the script.

The job uses Get Cost Over Time (`GET /v1/organizations/analytics/cost_report`), one of the legacy Claude Enterprise usage and cost reports. It returns cost in USD across a date range and needs an API key with the `read:analytics` scope. This command tests it from a terminal:

```bash
curl -G https://api.anthropic.com/v1/organizations/analytics/cost_report \
    -H 'anthropic-version: 2026-10-21' \
    -H "Authorization: Bearer $ANTHROPIC_API_KEY" \
    -d 'starting_at=2026-09-01T00:00:00Z'
```

The endpoint suits a check of her existing job. If Rosa builds a new integration, she should use `GET /v1/organizations/analytics/cost` in the Usage and Cost Analytics API instead.